**The Claude Console put a number in "Maximum content size in MB" that I never typed. Where did it come from, and what if I clear it?**

The Console filled it in based on the **Provider** you selected for the OpenTelemetry destination. This optional setting is the most content that the Claude API sends in each span. You'll find it under **Advanced** in the **Traces** section when **Span content** is set to **Full content**. You can edit the number to match what your observability platform accepts. Clearing the field doesn't remove every limit: left empty, it makes the API send as much content as the API allows.